**Why applications come back last and servers first**

Applications that call a self-hosted Claude Managed Agents server stay off after a database restore until a session with an unpaused agent proves that it can run a command. Workers and sandboxes start just before that, and only after three protective tasks are done: agents re-paused, `/workspace` files copied, and the workspace retention setting lowered to `0`. The servers alone come up at the very beginning. Bringing components back in these stages is how a pause survives the restore.